Before approving a deploy, a payments startup's release checker consults GitHub, Slack, Sentry, Grafana and Splunk. Its developer notices that even "is build 412 safe?" begins with a very large context, most of it function descriptions that go unused.

That matches a typical figure: tool definitions for this five-server combination can consume about 55k tokens before Claude does any work. The tool search tool on Claude Platform typically cuts that by over 85 percent, because a given request loads only the 3–5 tools Claude needs.

The change has two parts. First, a search variant, `tool_search_tool_regex_20251119` or `tool_search_tool_bm25_20251119`, joins the `tools` list and stays non-deferred. Second, the server tools are marked `defer_loading: true`. Their full definitions are still sent with each request; the flag governs only what enters the context window. Claude 4.5 and later models, such as `claude-opus-5-6`, support both variants.